**I built a Claude Code plugin on Windows and everything loads fine for me. My coworkers on Mac and Linux are missing one of the commands, even though the file sits inside the plugin folder. Any ideas?**

Check the component's path for backslashes. On macOS and Linux, Claude Code rejects a component path with a backslash anywhere in it, even when the path never leaves the plugin. Components declared that way load on Windows only. Your coworkers would see a `path escapes plugin directory` error, with the rest of the plugin loading without that component.

Rewrite the path with forward slashes wherever it is declared, in `plugin.json` or the marketplace entry:

```
./commands/deploy.md
```